Among the four Sonnet versions with automatic, token-triggered summarization on Claude Models on Google Cloud (Google managed) and Microsoft Foundry (hosted on Anthropic), one does not carry over to Microsoft Foundry (hosted on Azure). Versions 5, 5.5 and 5.6 are listed on all three platforms for this Messages API beta, which is called threshold compaction. The exception, missing only from the Azure-hosted list, is Claude Sonnet 4.6.